**Q: Should I go straight to Anthropic when I can't register a webhook endpoint? We offer EFS to customers, and the call returns 404.**

Do one check first. For a platform that offers Enterprise Frontier Safeguards (EFS) to its customers, a 403 or 404 error on registering a webhook endpoint has a two-step path:

1. Compare the error with the organization webhook errors that Anthropic documents.
2. If those don't explain it, ask your Anthropic account team.

The path is the same for both status codes, so a 403 on the same call would be handled just like your 404.